**Sign in with Claude: what the feature is and what it hands over**

Sign in with Claude is a Claude Platform feature that turns a person's Claude account into a login for a third-party application. A Claude user can create an account or return to an existing one from two places: the developer's connector inside Claude, or the developer's own app or website. The application gets the name and email address that the person agrees to share. Claude credentials are never passed to it.

The mechanism is Claude Platform OAuth. Every sign-in runs as an OpenID Connect (OIDC) authorization code flow protected by Proof Key for Code Exchange (PKCE), with Anthropic acting as the OpenID provider. A developer registers the product once as an OAuth app and obtains a client ID. That single registration serves the connector and the product alike.

From the user's side, the sequence has four stages. The person picks Claude and signs in to it. Claude then presents an approval page with the app's name and its request, which covers an identifier for the account plus the email address and name when the app has asked for them. Once the person approves, the browser goes back to the app's server. The app then receives those details in a signed ID token.

The feature is currently a Beta Service, meaning prerelease software. It is supplied under the developer's agreement with Anthropic, such as the Commercial Terms of Service, together with the Service Specific Terms. Endpoints, parameters and behavior may shift while the beta lasts, and the feature might not suit production use.